Vendor assessments, in Anthropic's "Zero Trust for AI Agents" guide, review a tool provider's security practices, update mechanisms, incident history and vulnerability response capabilities before adoption. Third-party risk management should explicitly ask suppliers how they are preparing for AI-accelerated exploit timelines and whether they are scanning their own code. The assessment includes free and open source software (FOSS), whose code should be downloaded and assessed directly. A large community and a long history of support would indicate that the original author isn't directly adversarial, though another submitter could still insert malware.